**Reviewing prior authorization requests**

Reviewing a prior authorization request with a synthesis of the clinical documentation is a task that concerns both payers and providers. In the Claude for Healthcare plugin from Anthropic's anthropics/healthcare repository, that task belongs to the skill named `prior-auth`. Like the rest of the plugin, it is under active development, is meant for evaluation against test or sandbox systems, and requires qualified human review before it informs a coverage or patient-care decision.